Alerts and pages, a section of the `oncall-handoff` report template in Anthropic's claude-tag-oncall plugin, opens with three sets of figures. The first counts pages, high-urgency pages and distinct monitors, compared with the previous window. The second splits them between business hours and off-hours, where off-hours means nights and weekends, judged by the team's workday in channel-local time. The third is an intake figure: how many alerts got any human response, such as an ack, a reply or an action.